Adam Ward's team at Anthropic ran the first tests of its Claude Code weekly sales digest with a handful of account executives. The team chose people it knew would be willing to spend time giving feedback and improving the report over time, by helping detect errors or suggesting how to expand or personalize coverage. Ward, a field marketer, turned this into a best practice in his August 24, 2026 article: pilot with a small, committed group.